**Checklist: auditing an older integration for thinking**

An application written for earlier Claude models may contain patterns that clash with thinking, the reasoning Claude performs before it answers and returns in thinking blocks. Thinking is on by default in the Claude Messages API; where it is off by default, the `thinking` field turns it on. Search the codebase for the following five patterns.

1. **A fixed token budget for thinking.** This is extended thinking. It is deprecated and tied to earlier models. With adaptive thinking, set as `{"type": "adaptive"}`, the amount of thinking adjusts to each request.
2. **Forced tool calls and prefills.** Either one conflicts with thinking. The request skips thinking or comes back with an error, so find every call site that uses them.
3. **History code that saves only the answer text.** The full response belongs in `messages`, thinking blocks included, so that Claude retains its earlier reasoning. Leave the blocks unmodified, and don't filter out the ones that are empty. When the next request returns tool results, the blocks are required.
4. **Code that rewrites the past.** Later thinking blocks can become invalid after a change to the system prompt, the tools, or earlier messages. Look for logic that swaps tool lists or edits old turns in the middle of a conversation. Anthropic's preserved thinking rules say which edits are safe.
5. **A thinking type that varies per request.** If one request uses one thinking type and the next uses another, the cached messages miss the prompt cache.